**Q: I'm already logged in to Claude Code on my laptop. I assume that's enough to try the merchant agent's Agent SDK runtime without setting an API key?**

Yes. The `merchant_agent_sdk` package in Anthropic's commerce-agents repository accepts either of two credentials: the `ANTHROPIC_API_KEY` variable, or a Claude Code installation that is already authenticated. For installation, run `scripts/install.sh`, which installs the package together with its dependencies. One of those is `claude-agent-sdk`, and it bundles the CLI that it starts, so the CLI arrives with the Python dependency. If you plan to run on another platform, the repository covers that in `docs/deployment.md`.